**Is there a Claude API call that returns the Claude Academy course enrollments for the people in my organization?**

Yes. The Claude API has an endpoint named List Academy Enrollments, which lists the Academy Enrollments of an organization's members. It uses the GET method:

```
GET /v1/organizations/academy/enrollments
```

An Academy Enrollment is a record of a member's progress in one Claude Academy course. In the Claude API reference, the endpoint is documented in the beta organization section, on the page titled Academy, at `https://platform.claude.com/docs/en/api/beta/organization/academy`.